Two different departures use the same command in the Claude Console. An engineer who moves off a project leaves one workspace, while an engineer who leaves the company leaves the Claude Platform organization. On `platform.claude.com/settings/members`, both go through the row's **More actions** menu (three dots), then **Remove member**, then **Remove**. The **Workspace** dropdown tells them apart: pick the project's workspace for the first case, and leave it on **All** only for removal from the organization.